Collectors use a trading-card price tracker whose agent visits many fan-run shops. The browser sits in a container behind a strict cloud firewall, with its DevTools port bound to `127.0.0.1`. The developer treats that port as private because nothing outside can connect to it.

A page running in the browser is inside the container, though. For deployments of the beta browser toolset in the Anthropic Python and TypeScript SDKs, rules enforced outside the container, such as a cloud firewall or a Kubernetes NetworkPolicy, don't see loopback traffic within it. With only those rules, a page can reach the DevTools port, which shows a list of the browser's open tabs and the address that controls each one.

The exposure extends past DevTools to anything else listening on loopback there, so the developer should review those listeners and not count on the firewall to shield them.